Three permission values can be given to an agent's custom tool in the Anthropic Terraform provider, as toolsets already allowed. They are written as objects:

```hcl
permission_policy = { always_allow = {} }
permission_policy = { always_ask = {} }
permission_policy = { auto = {} }
```

Each custom tool uses one of these alternatives. Release 0.2.0 (2026-12-15) extended the `permission_policy` attribute to custom tools on both agent resources, `anthropic_beta_agent` and `anthropic_beta_bedrock_agent`.